Financial professionals who want an AI assistant to research, analyze and generate documents on the basis of S&P Global data can use a set of pre-built skills made for that purpose. Those skills carry S&P Global's financial data and analytics into the AI workflow. They ship as the S&P Global Plugin, one of the partner-built plugins in Anthropic's anthropics/financial-services repository on GitHub, under plugins/partner-built/spglobal.